**`compaction_control` on the `anthropic` Python SDK 1.x**

`compaction_control` is a 0.x option of the `anthropic` Python SDK that does not survive the upgrade to 1.x. Code that uses it breaks, and its replacement is server-side compaction. When upgrading, search the project for `compaction_control` and move each call site over. Afterward, repeat the search and run the project's type checker if one is configured, since nearly every missed call site in this upgrade shows up as a type error once 1.x is installed.